Twice a week, a bookkeeping agent on Claude Managed Agents gets stuck on a tangled reconciliation. The developer copies the situation into a chat with a stronger model, reads its plan, and pastes that plan back to the agent.

An advisor does this hand-off inside the session. Introduced on August 7, 2026, an advisor is a model that the session's primary thread can consult in the middle of a turn for strategic guidance. It is configured in the agent's multiagent roster as an entry of this type, with `model` naming the model to consult:

```json
{"type": "advisor"}
```

The choice of model has one condition: the advisor has to be at least as capable as the model the agent itself uses.